Five inputs are supplied when this Python program launches a worker that serves custom tools from a self-hosted sandbox in Claude Managed Agents (beta): a client, the environment ID, the environment key, a working directory and a tools factory. Make sure `/workspace` is already present at startup.

```python
environment_key = os.environ["ANTHROPIC_ENVIRONMENT_KEY"]
environment_id = os.environ["ANTHROPIC_ENVIRONMENT_ID"]
async with AsyncAnthropic(auth_token=environment_key) as client:
    await EnvironmentWorker(
        client,
        environment_id=environment_id,
        environment_key=environment_key,
        workdir="/workspace",
        tools=lambda env: [*beta_agent_toolset_20260401(env), get_order_status],
    ).run()
```

`get_order_status` stands for your own tool implementation. The class taking these inputs is `EnvironmentWorker`, imported from `anthropic.lib.environments`.